**Q: MCP `ttlMs` of 0 or -1: does either mean "cache forever"?**

Neither does. `ttlMs` is the time-to-live in milliseconds that Model Context Protocol servers attach to results such as `tools/list`, and proposal SEP-2549 (created 2026-04-09, status Final) says it MUST be >= 0.

A value of 0 means the response SHOULD be considered immediately stale, and the client MAY re-fetch every time it needs the result. A negative value such as -1 breaks the rule for servers. A client that receives one SHOULD ignore it and treat it as 0, so the response again counts as immediately stale. These are the rules as SEP-2549 was accepted; consult the current MCP specification for authoritative requirements.